**Which model should tag the library catalog first?**

A public library's web developer wants subject tags generated for book descriptions. He assumes he must begin with the strongest model and has stalled on justifying the expense.

For many applications, the efficiency-first approach can be the optimal way to begin: start with a faster, more cost-effective model such as Claude Haiku 5.5. It runs in four steps:

1. Start the implementation with Claude Haiku 5.5.
2. Test the use case thoroughly, here with descriptions from many genres.
3. Evaluate whether performance meets the requirements.
4. Upgrade only if necessary for specific capability gaps.

The fourth step sets the bar for changing models. If Claude Haiku 5.5 tags the catalog well enough, the developer keeps it. If testing exposes a particular weakness that the tagger can't live with, that gap is the reason to upgrade.